Employees at an accounting firm log in to Windows each morning with their work account, then ask why connecting Microsoft 365 in the Claude desktop app means picking an account again. Desktop administrator Samuel wants to find the settings that cover this login.

Claude Desktop on 3P (third-party deployments) has two managed-configuration keys for Microsoft 365 sign-in, both in the Connectors category. `microsoftAuthDefaultAccount` is named "Microsoft 365 sign-in with the Windows account" in the app, which matches the staff's request. `microsoftAuthBroker` is named "Microsoft 365 native sign-in broker".

Both keys also work with the Admin Console. Samuel already manages devices through MDM (mobile device management), so a profile is another route: unless a label in a key's entry says otherwise, it can be set there, set in the local configuration file, or returned from a bootstrap server.